While drafting a request for a parking garage's gate assistant, a developer wants Claude limited to a single action per reply and types the switch beside `model` and `max_tokens`. That is the wrong level.

In the Claude API, `disable_parallel_tool_use` turns off parallel tool use, the default behavior that lets one response contain several tool calls. It is not a top-level request parameter. It is a field of the `tool_choice` object, next to `type`:

```json
"tool_choice": {"type": "auto", "disable_parallel_tool_use": true}
```

With type `auto`, the result is at most one tool call per response.

The garage's gate service is written in Go and its billing site in PHP, so spelling matters too. The Go and C# SDKs name the option `DisableParallelToolUse`, with a capital first letter. The PHP and Java SDKs name it `disableParallelToolUse`.